`pending` is the only status that stops a Claude Enterprise member from submitting another spend limit increase request. Each member has at most one such request open at any moment. A request marked `denied` blocks nothing, so the member may ask again immediately. Denial also leaves the admin's hands free: the member's spend limit can still be raised directly at any time, which the Spend Limits API supports through a per-user override at `POST /v1/organizations/spend_limits`.